**When a Claude SDK tool runner stops before the turn is done**

A tool runner that halts at the server timeout or at `max_tokens` on a request with `resumption` enabled is behaving as expected when the SDK isn't resuming automatically. If the conversation runs on the SDK's thread helper, you continue by sending a request that has no messages or by creating another tool runner on that thread. You don't pass the resumption token yourself, since the thread helper includes it. To have both helpers continue paused turns for you, use the SDK's automatic resuming, part of the Resumable Messages beta of the Claude API.